**Claude sometimes passes my screenshot tool a malformed URL. I only need to send back a one-line complaint. What's the simplest way in the Anthropic Python SDK?**

Pass a string to `ToolError` and raise it inside your `@beta_tool` function when validation fails. `ToolError` is the SDK's exception for reporting a tool error to the model. It can also carry content blocks, but a short message needs none:

```py
from anthropic import beta_tool
from anthropic.lib.tools import ToolError

@beta_tool
def take_screenshot(url: str) -> str:
    """Take a screenshot of a URL."""
    if not is_valid_url(url):
        raise ToolError(f"Invalid URL: {url}")
    return capture(url).data
```

Here `is_valid_url` and `capture` are your own helper functions. The model receives the message, including the URL that was rejected. Because a `ToolError` counts as a deliberate error response, the SDK doesn't log it.